Owen teaches high school chemistry and pulls lesson plans from his Drive into Claude. One morning he gets this error: "Please try again. You may need to reconnect with your Google Drive account." The fix is to reconnect Claude's Google connector, the link between Claude and his Google account.

1. Find the Google connector and click it to view the details.
2. Click "Disconnect."
3. Click "Disconnect" again in the confirmation message.
4. The next time he uses a Google Workspace feature in a chat, he is redirected to Google to re-authenticate.

Should the trouble continue, Owen can cut the link from Google's side. He visits myaccount.google.com/connections, searches for the Claude connection, clicks into its settings, and chooses "Delete all connections."